`anthropic-sdk-csharp` names the GitHub repository where Anthropic's C# SDK for Claude Platform is kept, at `https://github.com/anthropics/anthropic-sdk-csharp`. The SDK ships as a NuGet package. It includes beta support for Claude Managed Agents, and the classes for that feature appear as types whose names match `BetaManagedAgents*`. The method signatures of those beta classes are in the repository as well.